Priya's wedding seating-planner configuration is unchanged since Friday, yet on Monday its agent resources run under her administrator identity. In between she had signed in again as organization admin.

Her configuration for the beta Anthropic Terraform provider (`anthropics/anthropic`) on the Claude API has two provider blocks. One has `alias = "admin"` and `profile = "admin"` for organization resources, and one has no alias and serves the Claude Managed Agents resources. At a terminal, the unaliased block uses whichever `ant` profile is active. The `org:admin` login makes `admin` active, which hands that block an organization-level credential when it needs the workspace login.

She finds the active profile, marked `*`, and switches back:

```bash
ant profile list
ant profile activate <profile>   # the workspace login
```

The aliased block keeps using `admin`, because it names that profile itself.